**Q: Python Agent SDK: can I undo the agent's edits while messages are still streaming, or only after resuming the session?**

You can rewind mid-stream, with no resume and no session ID. Create a `ClaudeSDKClient` with file checkpointing enabled and `replay-user-messages` set so that prompt UUIDs (the checkpoints) appear in the stream. `acceptEdits` approves file edits without prompting. Inside the `receive_response()` loop, call `rewind_files()` and then `break`. Replace `your_revert_condition` with your own check.

```python
from claude_agent_sdk import ClaudeSDKClient, ClaudeAgentOptions, UserMessage

async def main():
    options = ClaudeAgentOptions(
        enable_file_checkpointing=True,
        permission_mode="acceptEdits",
        extra_args={"replay-user-messages": None},
    )
    safe_checkpoint = None

    async with ClaudeSDKClient(options) as client:
        await client.query("Refactor the authentication module")
        async for message in client.receive_response():
            if (
                isinstance(message, UserMessage)
                and message.uuid
                and message.tool_use_result is None
                and message.parent_tool_use_id is None
            ):
                safe_checkpoint = message.uuid
            if your_revert_condition and safe_checkpoint:
                await client.rewind_files(safe_checkpoint)
                break
```